**Q: Getting `msg_type` 12 from Zoom RTMS. Do I have to answer it?**

You do. That message is the heartbeat of Zoom Realtime Media Streams (RTMS), Zoom's WebSocket-based service for delivering live audio, video, screen share, transcript and chat data to a backend. According to the `zoom-rtms` skill, which belongs to the partner-built Zoom plugin in the GitHub repository anthropics/knowledge-work-plugins, the heartbeat is mandatory: the client must respond to `msg_type` 12 with `msg_type` 13, or the connection dies. The same skill notes that RTMS does not auto-reconnect, so a connection lost this way has to be re-established by your own code.